**Q: I logged a Managed Agents webhook body and the session details aren't in it. Did I misconfigure something?**

Nothing is misconfigured. Managed Agents webhook payloads, which Anthropic POSTs to your endpoint when a resource changes state, are thin by design. They carry the event type and resource IDs, and none of the resource's contents. Treat a delivery as a signal, then fetch the resource to get its current state. In the Python SDK, where webhooks and sessions live under the `client.beta` namespace:

```python
# raw_body and headers come from the incoming request
event = client.beta.webhooks.unwrap(raw_body, headers=headers)
if event.data.type == "session.status_idled":
    session = client.beta.sessions.retrieve(event.data.session_id)
```

The `unwrap()` call verifies and parses the delivery, and `retrieve()` returns the session as it stands now.